**Q: Does the Salesforce Development plugin's agent need to be switched on by hand for each project? And I assume it goes straight to the API?**

Neither is the case. The agent is `salesforce-dev`, the primary development agent of the Salesforce Development plugin for Claude Code. It activates automatically in Salesforce projects, which it recognizes by the presence of a `sfdx-project.json` file. Its routing puts the API at the end: requests go through skills first, then the SF CLI (the Salesforce CLI), and then direct API as a last resort.